**Does the way a developer authenticates or hosts Claude Code decide whether the Compliance API has a transcript?**

It does. Three setups produce no Compliance API session transcript. The first is a Claude Code session authenticated with a Claude Console Developer API key. The second is a session run through a third-party cloud platform: Amazon Bedrock, Google Cloud, or Microsoft Foundry. The third is a Claude Code cloud session, which runs on cloud infrastructure instead of the user's machine; this includes Claude Code cloud scheduled tasks, formerly called routines. The third case has an exception: a cloud session is captured when it belongs to a project in the new projects experience, where session coverage is in beta.